A legal team that wants all its reviewers to use one playbook can share a Claude project with them on a Team or Enterprise plan. Two cautions apply. Anything in the project's files can be opened by every person it is shared with, which is why a counterparty's draft belongs in a chat attachment. Also, an editor can alter who has access, so only playbook maintainers should hold the Can edit role.